**A tutoring app whose signals go nowhere**

Priya builds an online tutoring site on the Zoom Video SDK for Web. Tutors press a button to send a small custom message to students in the session, but the students' browsers receive nothing.

She is using the command channel, which exchanges custom data between participants in the same session. The command channel guide in the Zoom plugin (in Anthropic's knowledge-work-plugins repository) gives two causes for commands that are not received: `getCommandClient()` was not called after join, or the listeners were registered before join. The command channel subsystem is not active until a session has been joined.

The fix is the setup order. Join first, then call `getCommandClient()`, then register listeners:

```javascript
await client.join(topic, jwt, userName);
const cmdClient = client.getCommandClient();
client.on('command-channel-status', (status) => { /* ... */ });
client.on('command-channel-message', (payload) => { /* ... */ });
```

In Priya's code the message listener was attached before `client.join()`, so she moved it below the join.